**What are the basic steps when Claude changes a Word file that already exists?**

The docx skill, shown as an example in Anthropic's November 19, 2025 article "How to create Skills: Key steps, limitations, and examples", gives Claude four steps for editing an existing Word document. First, Claude reads the reference file `ooxml.md`, about 600 lines long, in full. Second, it unpacks the document with the skill's `unpack.py` script. Third, it creates and runs a Python script that uses the Document library, a Python library for OOXML manipulation. Fourth, it packs the result into the final document with `pack.py`. A skill here is a set of custom instructions, written in a SKILL.md file, that extends Claude's capabilities for a specific task.